# How to move EFS workspaces to a new Amazon S3 bucket in the Claude Console

Enterprise Frontier Safeguards (EFS), which is in beta, lets a workspace keep its Sealed Safety Data in customer-owned storage, meaning a bucket that you own and Anthropic writes to. This procedure replaces one Amazon S3 bucket with another.

## Before you start

Two situations call for a conversation with your Anthropic account team. If the destination is a Google Cloud Storage bucket, talk to them, because Anthropic caps how many buckets you can have. If you use Claude Platform on AWS, ask them before any bucket change.

## Steps

1. Create and connect the new bucket. Give it its own CloudFormation stack or, if you use Terraform, its own folder. Leave the existing stack alone: updating it to point at the new bucket cuts off Anthropic's access to the old bucket while your data is still there.
2. Open each workspace that uses the old bucket and choose the new bucket under **Sealed Safety Data storage**. Go straight from old to new. If you remove the old bucket from the workspace first, new Sealed Safety Data can go to Anthropic-managed storage.
3. Check **Safety Case and Transcript storage** in the same workspace. If it also uses the old bucket, choose the new bucket there too.
4. Save.

## After you save

The switch is not immediate. For a while, new Sealed Safety Data can keep arriving in the old bucket, and that remains possible even after you see objects in the new one. Keep the old bucket, and Anthropic's access to it, until everything in it is past the retention period and it no longer appears under **Storage destinations**. Removing either one early can cost you new data.